For a project in which Claude fills in a web form or reads a page, someone has to supply the browser. On the Claude API that is your own application, and Claude drives the browser through the client-side tool called browser use. Check the model first: Opus qualifies from Claude Opus 4.8 on, Sonnet from Sonnet 5 on, Haiku 5.5 is supported, and so are Fable and Mythos models. Check the product second, since the tool isn't available in Managed Agents.